**I'm writing one shell helper that creates external keys on both AWS and Google Cloud. Which headers can the two code paths share?**

Two of them. Anthropic's Create External Key examples for Claude Platform on AWS and for Google Cloud (Anthropic managed) both send:

```bash
-H 'Content-Type: application/json' \
-H 'anthropic-version: 2026-10-21'
```

The `anthropic-version` header is optional on this beta endpoint, which creates an organization-owned CMEK config for a KMS key, but both examples include it. The remaining credentials are platform-specific. AWS signs with SigV4 and adds `x-amz-security-token` and `anthropic-workspace-id`, while Google Cloud sends `Authorization: Bearer $(gcloud auth application-default print-access-token)`.